**Notebook session: three cells that make Claude API thinking blocks drop (Python SDK)**

With preserved thinking, a thinking block is valid only while the content before it stays as it was. These cells break that rule deliberately on `claude-opus-5-6` and print what the API reports in `input_transformations`.

*Cell 1* defines one turn. It uses the beta Messages method, because `block_binding` needs the beta header.

```python
import anthropic

client = anthropic.Anthropic()
messages = []

def ask(text, system=anthropic.omit):
    messages.append({"role": "user", "content": text})
    response = client.beta.messages.create(
        model="claude-opus-5-6",
        max_tokens=16000,
        thinking={
            "type": "adaptive",
            "block_binding": {"prefix_mismatch_behavior": "drop_block"},
        },
        system=system,
        messages=messages,
        betas=["thinking-binding-controls-2026-08-01"],
    )
    messages.append({"role": "assistant", "content": response.content})
    print("thinking:", sum(block.type == "thinking" for block in response.content))
    entries = response.input_transformations or []
    for entry in entries:
        if entry.type == "thinking_dropped":
            print(entry.path, entry.reason)
```

*Cell 2* builds a history. The questions take some work on purpose: under adaptive thinking, `claude-opus-5-6` can answer an easy prompt without a thinking block.

```python
ask("How many positive integers below 500 have exactly 6 positive divisors?")
ask("How many have exactly 8?")
```

Each call should print a thinking count and no entries.

*Cell 3* introduces a system prompt that the earlier requests didn't have.

```python
ask("How many have exactly 10?", system="Answer briefly.")
```

A system prompt comes before all of the messages, so it alters the prefix of every thinking block already in the history. When both earlier turns began with thinking, two lines follow the count:

```text
messages.1.content.0 prefix_binding_mismatch
messages.3.content.0 prefix_binding_mismatch
```

You may see fewer, because Claude can skip thinking on any turn. If no line appears, look back at the counts from cell 2. An empty array after a deliberate change can simply mean that `messages` holds no thinking block.